**There's a private channel in Teams where decisions get made, and I'm not in it. Could Claude pull the discussion for me now that Microsoft 365 is connected?**

It can't. The Microsoft 365 connector mirrors your own Microsoft 365 permissions, so Claude reaches a private Teams channel only when you are a member of it. A private channel that you can see is searchable by Claude, and one you don't belong to is out of its reach, just as it is out of yours. Teams access also requires a work or school account, because a personal Microsoft account doesn't include Teams at all. Claude can't change Teams settings or permissions either, so it has no way to give itself access.